**Q: What's "Noise" in the `/eval-builder` scores?**

In Claude Code's `/eval-builder` (public beta), Noise is the average number of comments that `/code-review` makes when it reviews a healthy pull request, meaning one with no known bug. The line looks like this:

```text
Noise       4.1 comments per review of a healthy PR, 0.3 of them important
```

Here each review of a healthy pull request produced 4.1 comments on average, and 0.3 of them had a severity of important. The count includes nits and pre-existing bugs that a review can hide. Comments that you label as real bugs are left out of the count.